`client.organization.plugins.list()` in the Anthropic Python SDK lists plugins through the Plugins API, which is for Claude Enterprise organizations. Passing `owner_type="organization"` limits the results to organization-owned plugins. The returned object can be looped over directly, and the loop fetches more pages automatically as it needs them. This example also sets `limit=20` and prints each plugin's ID and name:

```python
client = anthropic.Anthropic()

plugins = client.organization.plugins.list(owner_type="organization", limit=20)

for plugin in plugins:
    print(f"{plugin.id}: {plugin.name}")
```